Whether data gets JSON-serialised decides which argument carries it on `client.get`, `client.post`, `client.put`, `client.patch` and `client.delete` in the `anthropic` Python SDK 1.x. Anything given to `body=` is serialised as JSON without exception, and that breaks 0.x code which put `bytes` there. A raw payload, or an iterator that feeds a streaming upload, is passed as `content=`.

```python
client.post("/v1/example", content=b"raw payload", cast_to=httpx2.Response)
```